**Worked Example: Mapping a Request to Kiteworks MCP Server Features**

The Kiteworks MCP Server is offered as a plugin in the Claude marketplace (claude.com/marketplace/plugins/kiteworks-mcp-server), where it is described as securely connecting AI assistants to a user's Kiteworks instance for file, folder, and search operations. MCP is short for Model Context Protocol. This example takes an imagined request and matches each part of it to a listed feature.

Suppose a user writes to a connected assistant: "Check which account I'm using, find last month's meeting notes that mention the office move, summarize them, and save the summary as a new file."

1. **Checking the account.** The User Information feature covers this part, since it gives access to the current user's details and authentication status.
2. **Finding the notes.** The Search feature locates files and folders by name, path, content, or date range. "Last month" corresponds to a date range, and "mention the office move" corresponds to content. Had the user remembered the title or location of the notes, name or path would have been the matching criterion.
3. **Reading the notes.** Reading a file's contents is one of the File Management actions, and it supplies the text that the assistant summarizes.
4. **Saving the summary.** File Management also includes creating a file from content, which fits a summary that the assistant has just written.

The request uses two of the seven file actions. The other five are upload, download, rename, move, and delete, so a follow-up such as "rename that summary" or "delete the old draft" would also fall under File Management.